Anthropic is the issuer of the work-item `secret` (`ANTHROPIC_WORK_SECRET`) in Claude Managed Agents self-hosted sandboxes, so there is no generation step for you. The value comes on the work item a worker claims from the queue, and a worker that runs tools in-process takes it from that item by itself. Its only legitimate destination is the sandbox serving that session. Container images, shared volumes and logs must never hold it.